**What's "surge" staffing in Anthropic's 2026 Agentic Coding Trends Report?**

Dynamic "surge" staffing is something Anthropic envisions as one result of faster onboarding, which the report says began to collapse from weeks to hours in 2025. The idea is that businesses will be able to surge engineers on demand onto tasks that require deep codebase knowledge. Organizations could start staffing projects dynamically, bringing in specialists for specific challenges and shifting resources without the traditional productivity dip. The report presents this as an envisioned outcome, one way companies may change how they handle talent deployment and project resourcing.